The claude-tag-data-viz graphing skill assigns a job to each of three text elements on a chart. A title states what the chart shows, a subtitle carries the time range or scope, and a source caption says where the data came from and when. Any of them should be skipped only deliberately. In chartkit, the skill's helper module, all three are set through `finish`:

```python
ck.finish(ax, title="What the chart shows", subtitle="scope or time range",
          source="source: where the data came from, date")
```